**What's the safe way to pull just the reply text out of a Claude Opus 5.6 response in Python?**

Loop over `response.content` and check the type of each block. A Messages API response is a list of content blocks, and on Claude Opus 5.6 `thinking` blocks can come ahead of the `text` blocks, since thinking is always on. Code that relies on position can therefore pick up the wrong block. With the Python SDK:

```python
client = anthropic.Anthropic()

response = client.messages.create(
    model="claude-opus-5-6",
    max_tokens=4096,
    messages=[{"role": "user", "content": "Explain database indexes"}],
)

for block in response.content:
    if block.type == "text":
        print(block.text)
```

The `block.type` test skips any thinking blocks, wherever they appear, and prints only the text.